**`AgentToolContext` with the session tool runner (Python)**

`AgentToolContext`, the execution context for tool calls, is something you set up yourself when using the session tool runner, `client.beta.sessions.events.tool_runner()`, with Claude Managed Agents self-hosted sandboxes (beta). Passing the context to `beta_agent_toolset_20260401` gives the list for the runner's `tools` option. In this Python code, `client` is your SDK client and `work` is the claimed work item:

```python
from anthropic.lib.tools.agent_toolset import (
    AgentToolContext,
    beta_agent_toolset_20260401,
)

async with AgentToolContext(
    workdir="/workspace", client=client, session_id=work.data.id
) as env:
    tools = beta_agent_toolset_20260401(env)
```

Because `workdir` is `/workspace`, the session's skills are downloaded to `/workspace/skills/<name>/`.